A freelance podcast producer has been pulling Zoom recordings through Claude for a while. Today the same request comes back with code `-32001` and the words `Invalid access token`, even though her token is still set.

According to the MCP error reference in the partner-built Zoom plugin (anthropics/knowledge-work-plugins), this message covers four possibilities: the token has expired, it has been revoked, it is malformed, or it is missing required scopes, the named permissions a token carries. This differs from the other `-32001` message, `Access token is required`, which means the bundled connector has no token at all.

The prescribed fix is to refresh the token and to verify the MCP-specific scopes. Both steps apply, since missing scopes produce this message just as expiry does. For listing recordings, testing showed `recordings_list` asking for `cloud_recording:read:list_user_recordings` or its admin/master variants.